**Our mail relay has a short internal name that everyone here uses, just `smtp`. I'm setting up risk detection alert emails for self-hosted Claude Managed Agents on Docker Compose. Can I type the short name as the host?**

Use the full hostname instead. On a Docker Compose deployment, `mail.host`, the setting that names your SMTP server, should hold the complete name, such as `smtp.example.com`:

```yaml
mail:
  host: smtp.example.com
  from: cma-server@example.com
  recipients:
    - alerts@example.com
```

Two other rules apply to the same value. It carries no port, and the certificate that the SMTP server presents must match it, so check the full name against that certificate. Put the value in the settings file, where Docker Compose deployments keep every email setting apart from the password, and restart the server afterward.